The `=?base64?` prefix and the `?=` suffix together mark a header value as Base64 under SEP-2243, the MCP proposal for Streamable HTTP transport headers (created 2026-02-04). Both parts are needed. If either one is absent, the server treats the value as a literal string and does not decode it:

```
SGVsbG8=             (missing prefix: literal)
=?base64?SGVsbG8=    (missing suffix: literal)
=?base64?SGVsbG8=?=  (complete: decoded to "Hello")
```

The SEP is Final and historical, and the current Model Context Protocol specification is authoritative.